**Protocol fields on an Office agents OpenTelemetry settings update**

Updates to an organization's OpenTelemetry monitoring export settings for Office agents show up in the Claude Compliance API activity feed (`GET /v1/compliance/activities`), and the record has room for two protocol strings: a previous one and a new one. Neither is guaranteed, because both are optional and both may be null. The activity type to look for is `org_office_agents_otlp_settings_updated`, and its two fields are named `new_otlp_protocol` and `previous_otlp_protocol`.